**Granting write access to vaults and environments without an organization-wide role**

Someone who needs to edit Claude Managed Agents vaults or environments through the Anthropic Terraform provider doesn't need a higher role across the whole organization. On the Claude API, a login with a role like user or billing has read access only to agents, deployments, vaults, vault credentials and environments. Writes require a developer role or above, and that role can be limited to the workspace in which the login acts. In that workspace, Workspace Limited Developer satisfies the requirement.